**Q: Our Claude Desktop profile has `isDxtSignatureRequired` and `isDxtEnabled`, and I see no deprecation notice, so I assume they're fine. Yet an unsigned extension loaded. How?**

The missing notice is not a good sign. Claude Desktop v2.37337.1 (2026-10-13) made both names unrecognized keys: the settings no longer applied and the deprecation notice no longer appeared. The replacements are:

- `isDesktopExtensionEnabled` for `isDxtEnabled`;
- `isDesktopExtensionSignatureRequired` for `isDxtSignatureRequired`.

Until `isDesktopExtensionSignatureRequired` was set, unsigned extensions loaded, which explains what you saw. Until `isDesktopExtensionEnabled` was set, extensions were off on third-party deployments and allowed on standard deployments. Rename both keys in your managed configuration.